The night before an executive meeting, a logistics planner named Ingrid learns that her time slot has been cut in half. Her eighteen-slide deck from Claude needs to shrink and be reshuffled, and she doesn't want to work through it piece by piece.

For changes to several slides, their order or the look of the whole deck, Claude Slides lets her ask in the conversation beside the deck. She says which slides she means, by number or by title, and Claude is designed to change only those. Requests can look like these:

- "Slide 4 is a wall of text. Turn it into a chart and one takeaway line."
- "Cut this to a five-slide version for the executive summary, and move the risks slide ahead of the timeline."

For a single element on one slide, a comment sent to Claude is the better fit.